Owen, a freelance DevOps contractor, wants a lookup table of a client's skills keyed by their readable labels. He has two worries: some skills may have no label, and two skills may share one.

Only the second worry applies. In the `anthropic_beta_skills` data source of the Anthropic Terraform provider (`anthropics/anthropic`, public beta), `display_name` is a human-readable, single-line label of at most 255 characters. It is always set, because when it is omitted at creation it is derived from the `name` in the skill's SKILL.md frontmatter. It is not unique, however, so two skills can carry the same label.

Owen keys the table on `id`, the skill's unique identifier, and keeps the label as the value:

```hcl
data "anthropic_beta_skills" "all" {}

output "labels" {
  value = { for s in data.anthropic_beta_skills.all.items : s.id => s.display_name }
}
```